A logistics coordinator named Priya updates a monthly freight report whose layout her department has used for years: negatives carry minus signs and inputs are typed in purple. She worries that an agent adding this month's rows would restyle everything to its own taste.

Claude's instructions in the `xlsx` skill, part of the Excel demo in Anthropic's claude-agent-sdk-demos repository, address this case. When updating a template, Claude is told to study and exactly match the file's existing format, style and conventions, and never to impose standardized formatting on a file with established patterns. The skill has its own defaults for financial models, such as blue inputs and parentheses for negative numbers, but it ranks them lower: "Existing template conventions ALWAYS override these guidelines". Under that rule, Priya's minus signs and purple inputs are the pattern for the new rows.